**The eval runner as the first suspect for impossible numbers**

The eval runner is the program that executes each round's cases in the claude-api skill's `/claude-api hillclimb` loop, which improves a Claude-powered app against a fixed eval. It records the per-row data behind the perf columns. Three signs show that it has a bug: a round cost of `$0.00`, a latency of `0.0s`, and result rows that lack the `usage` or `latency_s` fields feeding those columns. Numbers produced under any of these conditions do not count as results for the round.